Suppose a turn on the Claude API takes an initial request, two resuming requests and one retry, and the API serves all four. The developer pays for four requests. This is the basic billing rule of Resumable Messages (beta): charges attach to every served request within a turn, and retries are counted among them.